The **Check your setup** test in Enterprise Frontier Safeguards (beta, Claude Platform) has one case where it proves nothing. Normally, new objects under `slab/` or `safeguards-data/slab/` appear after a workspace's bucket selection takes effect. When another workspace already sends data to that same bucket, new objects don't show that this workspace's change took effect. In that case, ask your Anthropic account team before you send real traffic to the workspace.